**Questions from a legal operations lead about Projects in Claude**

A Project in Claude stores reference documents in its knowledge base and applies custom instructions across its conversations. These questions concern rolling one out for contract review.

*Does every reviewer have to configure a separate Project?*
On Team and Enterprise plans they do not, because a Project can be shared. Colleagues receive the same setup and review against identical standards. When a standard changes, one update to the knowledge base reaches all users.

*Our playbooks sit in shared storage. Must we upload them by hand?*
Connecting storage is an optional alternative. Enabling the Google Drive integration lets Claude pull playbooks, templates and term lists straight from shared drives. Microsoft 365, Notion and Box accounts can also be connected, and other connectors are available for documentation kept elsewhere.

*We redline in Word. Will the output need converting?*
No conversion is needed. Claude can analyze Word documents and return its deliverables as .docx files, which fits a workflow built on redlining and collaboration.

*Can the review standards guide help new hires?*
It can be reused for onboarding. Ask Claude to base a training document on the guide, one that explains the review philosophy, walks new associates through the workflow and includes annotated examples of how the team handles common issues.

*Is the method limited to legal teams?*
Any domain with established practices can apply it. Finance teams can capture reporting standards, research teams can codify methodology, and marketing teams can document brand voice.